A 400 error on a Claude API request that uses the deprecated extended thinking setting can come from a thinking budget outside its allowed range. A budget of 1,000 fails because the floor is 1,024 tokens. A budget of 4,000 paired with `max_tokens` of 4,000 fails as well when thinking isn't interleaved between tool calls, since the budget then has to stay strictly below `max_tokens`. The field that both limits apply to is `budget_tokens`.